`az ad sp show` is the command that the claude-for-msft-365-install plugin uses to verify admin consent for the Claude Office add-in:

```bash
az ad sp show --id c2995f31-11e7-4882-b7a7-ef9def0a0266 --query appId -o tsv
```

There are two outcomes to look for. If the output is the same GUID, `c2995f31-11e7-4882-b7a7-ef9def0a0266`, the add-in's service principal exists in the tenant and consent worked. If the command errors with "does not exist", consent didn't complete.